**No verdict is not approval for a Claude Code model switch**

When the hooks that decide on a model change stop before giving any answer, Claude Code blocks the change and leaves the session on its existing model. A missing verdict never counts as a yes. To find the cause, use `claude --debug`, and retry the switch afterward. The reported reason depends on how the run ended. A failed hook produces `a PreModelSwitch hook failed before answering`, and a closed control stream produces `PreModelSwitch hooks were cancelled (the control stream closed) before answering`.